**Q: If I set a session budget in Claude Managed Agents, does each subagent get that amount to spend? Mine run on different models.**

No. A session budget in Claude Managed Agents (beta) is one cap that all of the session's threads share, where a thread is the place each agent does its work. The amount is expressed in cents, so "500" means $5 for the session as a whole, not $5 per agent.

Mixed models are accounted for thread by thread: each thread's cost is priced at the model that served that thread. As the shared cap is reached, the threads pause independently of one another.